To learn what went wrong in a reported regression of Anthropic's Terraform provider, read the indented lines, which carry Terraform's message or the differing values. To learn where it happened, read the line above them, which gives the kind, resource type, stage and file in that order. In this example the kind is `reference`, the resource type is `anthropic_beta_agent`, the stage is `validate`, and the file is `parts/output.t0_49`:

```
✗ reference  anthropic_beta_agent  [validate] — parts/output.t0_49
      tools.agent_toolset_20260401.configs.name — Unsupported attribute: This object does not have an attribute named "name".
```

This layout is how `tfcompat`, in anthropics/terraform-provider-anthropic, prints a finding.